**The `MCP-Protocol-Version` header**

`MCP-Protocol-Version` is a header used on the Streamable HTTP transport of the Model Context Protocol (MCP). In MCP version `2026-07-28`, it carries the same protocol version that the request declares under the `io.modelcontextprotocol/protocolVersion` key of its `_meta` field. The header comes in addition to the `_meta` entry, which every request includes.

```http
MCP-Protocol-Version: 2026-07-28
```